After each match day, an amateur football league's app uploads a results file and mounts it into a Claude Managed Agents session that writes the round-up. The developer is adding cleanup code and wonders what, if anything, has to be removed by hand.

Two files exist after a mount, and their lifetimes differ. Creating the session makes a session-scoped copy with its own `file_id`, and that copy is garbage-collected with the session, so the app has nothing to do for it. The original, returned by `client.beta.files.upload({ file })` in the TypeScript SDK, stays until the app deletes it with `files.delete(uploaded.id)`.

The ID for that call is `uploaded.id`, which is not the same value as `session.resources[0].file_id`. If the league wants to keep the original upload, it simply skips the delete call, and the file remains.